**Q: If a user installs 20 Agent Skills, won't my agent's context be stuffed before the conversation even starts?**

It won't, because skills-compatible agents use progressive disclosure, a strategy of loading skill content in tiers. An agent with 20 installed skills does not pay the token cost of 20 full instruction sets upfront. At session start it loads only the catalog, the name and description of each skill, at about 50-100 tokens per skill.

Full instructions, meaning a skill's `SKILL.md` body, are paid for only when that skill is actually used in the given conversation. If two of the 20 skills are activated, two instruction sets are loaded. The base context stays small, and the model still gets specialized knowledge on demand.